Listing the contents of a directory or launching a script in Anthropic's sandboxed container is shell work, and Claude can do it as soon as code execution is enabled in a Claude API request. Enabling it means placing one definition in the `tools` array:

```json
{
  "type": "code_execution_20260120",
  "name": "code_execution"
}
```

No extra entry for a shell is needed. The shell-command capability that comes along automatically with that definition is called `bash_code_execution`.